**Q: I saw "Galileo" mentioned in connection with Rakuten and Claude. Is that an agent or an internal tool?**

Neither: it refers to people. Yusuke Kaji, Rakuten's General Manager of AI for Business, uses "Galileo" for power users of Claude Managed Agents who contribute across domains far beyond a single specialty or discipline. His example was product manager Shoko Sakamoto. Working by herself with agents, she built FinOps pipelines across multiple public clouds, fetching data from their APIs, building dashboards from scratch to monitor trends and implementing customized views for various stakeholders. She also set up ambient agents with observability skills, which tracked anomalies in the products she managed and notified her when something came up.